# How to Authenticate a Zoom Bot and Join a Meeting

These steps follow the C++ Meeting SDK patterns in the meeting-bots guide of the partner-built Zoom plugin (anthropics/knowledge-work-plugins).

**1. Generate a JWT.** This signed token authenticates the SDK. It is issued now, expires 24 hours later, carries the key as `appKey` and the expiry as `tokenExp`, and is signed with HS256 using the secret.

```cpp
void generateJWT(const string& key, const string& secret) {
    auto iat = chrono::system_clock::now();
    auto exp = iat + chrono::hours{24};

    m_jwt = jwt::create()
        .set_type("JWT")
        .set_issued_at(iat)
        .set_expires_at(exp)
        .set_payload_claim("appKey", claim(key))
        .set_payload_claim("tokenExp", claim(exp))
        .sign(algorithm::hs256{secret});
}
```

**2. Authenticate the SDK,** then wait for the `onAuthenticationReturn` callback.

```cpp
AuthContext ctx;
ctx.jwt_token = m_jwt;
m_authService->SDKAuth(ctx);
```

**3. Pick the second token.** Your own meetings require JWT + ZAK, and the ZAK goes in `param.userZAK`. External meetings after Feb 2026 require JWT + OBF, and the OBF goes in `param.onBehalfToken`. External meetings before Feb 2026 need only the JWT.

**4. Fill in the join parameters and join.** The bot joins without login, supplying a meeting number, display name and password. Video is switched off because bots typically don't need it. Audio stays on because transcription depends on it. The guide's sample shows both token fields, each marked with the case it serves.

```cpp
JoinParam joinParam;
joinParam.userType = SDK_UT_WITHOUT_LOGIN;
JoinParam4WithoutLogin& param = joinParam.param.withoutloginuserJoin;
param.meetingNumber = meetingNumber;
param.userName = "My Transcription Bot";
param.psw = password;
param.isVideoOff = true;
param.isAudioOff = false;

param.userZAK = zakToken;        // own meetings
param.onBehalfToken = obfToken;  // external meetings, after Feb 2026

err = m_meetingService->Join(joinParam);
```